Lucía is a blind backend developer whose assistive software struggles with rich terminal interfaces. She wants Claude Code to present plain text, and she wants to hear which permission mode she has switched into.

Screen reader mode fits. Claude Code 2.1.208 (July 14, 2026) added it as an opt-in plain-text rendering for screen reader users, so she has to turn it on. Any one of three methods works. She can pass a flag:

```
claude --ax-screen-reader
```

She can set the environment variable `CLAUDE_AX_SCREEN_READER=1`. Or she can add this to her settings:

```json
{
  "axScreenReader": true
}
```

Version 2.1.210, also from July 14, 2026, made screen reader mode announce permission mode changes aloud when cycling modes with Shift+Tab. Lucía chooses the settings entry and confirms with `claude --version` that she has 2.1.210 or later.